At a veterinary practice, the receptionist works through callers' messages each morning. For every message she wants three buttons in her tool: open it, change whether it counts as read, and throw it away.

One Zoom Phone API path serves all three, and the HTTP method selects the action. The path is `/phone/voice_mails/{voicemailId}`, where `{voicemailId}` identifies the voicemail.

```
GET    /phone/voice_mails/{voicemailId}
PATCH  /phone/voice_mails/{voicemailId}
DELETE /phone/voice_mails/{voicemailId}
```

The open button sends GET, the operation `getVoicemailDetails`, which returns voicemail details. The read button sends PATCH, named `updateVoicemailReadStatus`, which updates the voicemail's read status. The discard button sends DELETE, named `deleteVoicemail`, which deletes the voicemail. Downloading is handled elsewhere, through `GET /phone/voice_mails/download/{fileId}`. The Zoom plugin's rest-api skill in anthropics/knowledge-work-plugins lists these operations against the base URL `https://api.zoom.us/v2`.